**Vault URI, key name, tenant ID**

Those three values are what a platform on Claude Platform collects from a customer whose Enterprise Frontier Safeguards (EFS) key lives in Azure Key Vault. Before sending them, the customer marks the key with their user profile ID and doesn't alter its case. Lowercasing is the rule for Google Cloud KMS, not for Azure. The marking happens at the same step where the Azure customer-managed encryption key (CMEK) guide adds the organization tag, and the additional tag is called `anthropic-efs-user-profile`.